Watch Claude while it runs code, and stop it when it touches data you did not expect. Anthropic gives this advice because a file or website can contain inconspicuous instructions from an attacker. Two outcomes are possible: Claude fetches and executes untrusted code in the sandbox, or it sends information from its context, such as prompts, projects, Google integrations or data arriving via MCP (Model Context Protocol), to a malicious third party over the network. Problems can be reported with thumbs down. The warning applies to Claude's code execution and file creation feature.